Gardeners using a planting-calendar app ask for the sowing date of a single vegetable, and the answer sits in one row of a very long seed catalog PDF. The developer sees token usage jump on every such question, because the whole catalog is loaded to find that row.

Dynamic filtering in Claude Platform's web fetch tool addresses this. Claude writes and runs code that filters the fetched content before it reaches the context window, keeping the relevant information and discarding the rest. Token consumption drops while response quality is maintained.

The feature is available with Claude 4.6 and later models and with Claude Mythos Preview. To use it, choose `web_fetch_20260209` or a later version in the Messages API request, here in Python:

```python
model="claude-opus-5-6",
tools=[{"type": "web_fetch_20260318", "name": "web_fetch"}],
```

The API enables the underlying code execution tool automatically. Azure-hosted deployments on Microsoft Foundry do not support dynamic filtering.